**The `mcp dev` command**

`mcp dev` starts the MCP Inspector, the browser-based testing tool included in the Python SDK for the Model Context Protocol (MCP). The command takes the server file as its argument:

```
mcp dev mcp_server.py
```

Here `mcp_server.py` is the file that contains the MCP server. The project's Python environment must be activated before the command is run, and the project's README gives the exact activation command.